An engineer moving a warehouse-robot planning agent to Amazon Bedrock with Claude Mythos 5.1 queries the Models API with the beta header, finds `capabilities.compaction` reported, and concludes that reasoning in recent turns will survive summarizing older ones. That conclusion doesn't follow.

`capabilities.compaction` reports only on-demand compaction itself (beta `compact-2026-09-04`). It says nothing about the append-only form, where thinking blocks in the kept turns stay valid after compaction.

The place that names that form's models and platforms is the Availability section of `https://platform.claude.com/docs/en/build-with-claude/compaction-thinking-blocks`. If a model isn't listed there for your platform, assume the form is unavailable. Claude Fable 5.2, Claude Mythos 5.2 and Claude Mythos 5.1 on Amazon Bedrock are examples of such gaps, so this engineer should plan on Claude Mythos 5.1 not having the form on Bedrock.